**A long-time customer already has a `uprof_` ID with us and now wants EFS on Bedrock. New profile or keep the old one?**

Keep it. When an end customer already has a user profile and keeps it, a platform offering Enterprise Frontier Safeguards (EFS) on Amazon Bedrock marks that existing profile as eligible rather than creating another.

The profile shouldn't change at all. If a different one is truly needed, two limits apply. A Bedrock project that's linked to one profile can't move to another, so you repeat the whole onboarding with a new profile and a new project. You also shouldn't change the end customer's profile more than once in any 30-day period.